**Limiting which GitHub accounts can be linked to a Claude organization**

Samuel is the Owner of his company's Team plan. He notices that members using Claude Code on the web have connected a mix of personal GitHub accounts and side-project organizations, and he would prefer a tidy set. Reminders in the team chat have not worked.

The Git providers setting in Claude Code on the web fits this need. The Claude Code 2.1.334 release (December 1, 2026) added it, and it lets Team and Enterprise Owners limit which GitHub organizations and personal accounts can be linked to their organization.

The setting is off by default, so it imposes no limit until an Owner turns it on. Samuel, as a Team Owner, can enable Git providers and use it to restrict linking to the GitHub organizations and personal accounts he wants.